Before letting an automated helper touch her team's code, an engineering manager asks a plain question: what can it use, and what does it leave behind?

The issue-fixer agent in the Sentry autofix quickstart (anthropics/claude-quickstarts) is configured with an Opus model and runs in a Claude Managed Agents session. For the code it has the bash, read, edit and grep tools. For the error it has Sentry MCP tools: `get_sentry_resource`, `search_*` and `analyze_issue_with_seer`. Seer is Sentry's root cause analysis.

In the quickstart's flow, the agent reads the issue and Seer's analysis through the Sentry MCP server, reproduces the bug, fixes it, and pushes a branch named `autofix/<short-id>`, where the short ID is the Sentry issue's identifier, such as `SHOP-1A`. The manager's team reviews the resulting pull request and merges it.